Priya has just taken over a small internal tool that listens for Zoom events over a live connection, and she wants to know which settings belong in the project's configuration file before she deploys it to a new server. The websockets skill in the partner-built Zoom plugin for Claude, published in the GitHub repository anthropics/knowledge-work-plugins, answers this with a list of four standard `.env` keys for Zoom WebSockets integrations:

```
ZOOM_CLIENT_ID
ZOOM_CLIENT_SECRET
ZOOM_ACCOUNT_ID
ZOOM_SUBSCRIPTION_ID
```

They are not all needed at the same moment. The client ID and client secret are always required. `ZOOM_ACCOUNT_ID` applies when the app runs in Server-to-Server OAuth mode. `ZOOM_SUBSCRIPTION_ID` is needed after setup, once the subscription exists. Priya can check the `.env` file she inherited against these four names and see which ones her setup still lacks.